The form at https://claude.com/form/workload-authorization-grants is where an organization requests one particular Claude Managed Agents beta. Sending the Managed Agents beta header, `managed-agents-2026-04-01`, is part of using the feature on the Claude API, but the organization also needs to have been given access. The feature behind that form lets agents reach OAuth-protected MCP servers as themselves, with no stored secret, and its name is workload authorization grants (WAG).